For a restaurant group's menu-sync assistant, two kinds of access are needed: a login for an MCP server that manages menus, and a key for a delivery service. The developer currently pastes both into the opening message and renews the login by hand.

Vaults are the Claude Managed Agents mechanism for this. The optional `vault_ids` array on session creation takes vault IDs, which carry the prefix `vlt_`. Through them a session gets MCP credentials that refresh automatically, plus `environment_variable` secrets that are substituted at egress. In TypeScript, where `vaultId` is a `vlt_` ID:

```ts
const session = await client.beta.sessions.create({
  agent: agent.id,
  environment_id: environmentId,
  vault_ids: [vaultId],
});
```

The list is fixed when the session is created. An update request that sets `vault_ids` is rejected, so she needs to know which vaults a run requires before starting it.